Holding on to a geography pin across an edit to an agent's model settings takes a deliberate step in Claude Managed Agents. Consider an agent on `claude-opus-5-6` whose model requests are pinned to `"global"`. This update removes the pin, even though it never mentions geography:

```json
{"model": {"id": "claude-opus-5-6", "effort": "high"}}
```

A supplied `model` object replaces the stored object's fields, and `effort` is the only one treated differently. To keep the pin, every `POST /v1/agents/{id}` that carries `model` has to include `inference_geo` inside that object again.